**I figured `--bare` only skips *discovering* hooks, so I passed mine in with `--settings`. They still aren't firing. Bug?**

That is the expected behavior. Claude Code's bare mode doesn't run these hooks even when you hand them over explicitly. The following all stay inactive:

* hooks passed with `--settings`
* hooks in the `hooks/hooks.json` file of a plugin loaded with a flag
* hooks under that plugin's `hooks` manifest key
* Agent SDK hook callbacks

The fix is to drop `--bare` for any run that needs them. Be aware of what comes with that: without `--bare`, `claude -p` also runs the hooks in the project's `.claude/settings.json` and connects the MCP servers in its `.mcp.json`, with no trust dialog, even in a folder you have never trusted.